A model can take the right code execution tool version and still be unable to call your tools from code. Claude Haiku 4.5 is such a case on the Claude API: `code_execution_20260120` and newer versions are accepted, but programmatic tool calling is unsupported. To learn a model's status ahead of a request, look the model up in the Models API and check the value of `capabilities.code_execution.supported`.